**`tools` and accidental re-enabling**

`tools` (C#, Go: `Tools`) is the part of an agent that an update replaces in Claude Managed Agents on Amazon Bedrock (beta). Replacement has a side effect for tools that were turned off. A tool is disabled by an entry inside `tools`, and if the update omits that entry, the tool can become enabled. Build the update from what the agent currently has, and send everything in `tools` that should remain, the disabling entries included, next to the change that you intend to make.